`BetaAgentNewParams` and `BetaSessionNewParams` split the configuration of a minimal Claude Managed Agents setup in the Go SDK. The agent struct, `anthropic.BetaAgentNewParams`, has a `Tools` field whose toolset carries the permission policy (`auto` needs Go SDK 1.72.0+) and the `Enabled` switches for `web_fetch` and `web_search`. The session struct, `anthropic.BetaSessionNewParams`, receives `AsyncTools`, `Title` and `EnvironmentID`. A session can still override the agent's model, system prompt and tools, for that session only, through the `agent_with_overrides` form of `agent`.